**Briefing: the Plintify connector, firm data and project papers**

**What the plugin contains.** The Plintify plugin for Claude, aimed at Italian construction documentation, pairs a connector with skills. The connector shares the plugin's name, Plintify, and connects to app.plintify.com. The skills on the marketplace listing include `nuovi-prezzi`, `dati-dello-studio`, `cronoprogramma`, `computo`, `chiusura-cantiere` and `capitolato`.

**Reading a firm's data.** The skill named `dati-dello-studio`, meaning "the firm's data", explains how to read that data under one condition: Plintify is connected to Claude. In that state, tools such as the following are present. The English glosses translate their Italian names.

- `elenca_documenti`: list documents
- `cerca_nei_documenti`: search in the documents
- `leggi_documento`: read a document
- `elenca_fonti_di_prezzo`: list price sources
- `cerca_voci_di_prezzo`: search price items

These five are examples and do not form the complete set.

**Turning project papers into a bill of quantities.** The `computo` skill has a different purpose. It gives the method that a quantity surveyor, the computista, follows to write a computo metrico (bill of quantities) or a computo metrico estimativo. Its starting material is the papers of a project, which the listing spells out as reports, the capitolato (specifications), lists, drawing sheets in PDF and extracted DWG drawings.

**How the two skills differ.** `dati-dello-studio` concerns access to a firm's documents and prices through tools once the connection exists. `computo` concerns a professional's method for producing one kind of document from a project's papers.